Six Opus models, four Sonnet models and one Haiku model can reason after tool results without the condition placed on Opus 4.5 and Haiku 4.5. For Haiku it is `claude-haiku-5-5`. Sonnet has `claude-sonnet-4-6`, `claude-sonnet-5`, `claude-sonnet-5-5` and `claude-sonnet-5-6`. Opus has `claude-opus-4-6`, `claude-opus-4-7`, `claude-opus-4-8`, `claude-opus-5`, `claude-opus-5-5` and `claude-opus-5-6`. The conditional pair, `claude-haiku-4-5-20251001` and `claude-opus-4-5-20251101`, requires the beta along with extended thinking, which is deprecated. The Claude Platform feature in question is interleaved thinking.